Halfway through a long task in the #line-3 Slack channel, Claude stopped. Minutes earlier, a developer at the elevator maintenance company had changed how Claude acts in that channel when outside technicians are present.

The two events may well be linked. The setting that the developer touched is the Claude Tag guest policy, which decides what Claude does while a Slack guest is in the channel. Changing it on a channel can end Claude's running sessions there.

The change goes through the Claude Tag API, a beta available only to Claude Enterprise organizations. In Python it is `client.beta.organization.claude_tag.slack_channels.update`, called with the channel's `slch_` ID and a `guest_policy` key in `settings`. The developer now asks in the channel whether Claude has work in progress before sending such an update, and leaves `guest_policy` out of unrelated updates, where an omitted setting keeps its value.